**"Password Optional" prompt in the Zoom React Native Meeting SDK example**

"Password Optional" is the prompt shown in the example UI for Zoom's React Native Meeting SDK wrapper. According to the troubleshooting notes of the partner-built Zoom plugin for Claude (anthropics/knowledge-work-plugins repository), the example's code contradicts that label, because it blocks the join if the password is empty. The wrapper's type does allow `password` to be optional. What happens at runtime depends on the configuration of the meeting.